**Could truncation explain why short answers looked cheaper in Anthropic's answer-format test? The `max_tokens` values weren't the same.**

Truncation played no part, because no response reached its cap. The one-line and two-line formats ran with `max_tokens` at 700, and the six-section memo format ran with 3,000.

The test was a 20-issue triage job on Claude Sonnet 5 in August 2026, with prompt caching on and figures averaged over three runs per final-answer instruction. Moving from two lines to one cut output tokens by 39% and cost per run by 13%. Going the other way, the memo used six times the output tokens of the two-line answer and cost 2.8 times as much as the one-line answer.